A government affairs specialist logged an agency's request for information months ago and has never been pinged about it. She wonders whether it slipped through.

If the entry is typed `watch`, the quiet is intended. In the gap-surfacer skill of the regulatory-legal plugin in Anthropic's claude-for-legal repository, `watch` marks a forward-looking item, such as an ANPR, an RFI or a proposed rule not yet final. It carries no compliance obligation today, and policy work waits for the final rule.

```yaml
gap_type: "watch"
```

These items get no automatic reminder, unlike compliance gaps (30 days before due) and `comment-decision` items (21 days before). The reminder logic names two occasions for revisiting a `watch` item: when the tracker is reviewed, or when an NPRM is logged for the same regulation. The entry's `due:` field is a revisit date, not a compliance deadline.